**Q: I heard compaction is always on in Managed Agents. Does that mean I can rely on it that way on Microsoft Foundry or Google-managed Google Cloud?**

Plan on the Messages API there. Threshold compaction (beta), which automatically summarizes older context, is listed only for the Messages API on Claude Models on Google Cloud (Google managed), Microsoft Foundry (hosted on Anthropic) and Microsoft Foundry (hosted on Azure). None of the three has a Managed Agents entry for it. On the Messages API the feature is opt-in, through a `compact_20260112` edit in `context_management.edits`. The always-on Managed Agents behavior is listed, in beta, for the Claude API, Claude Platform on AWS and Claude Models on Google Cloud (Anthropic managed).